Dmitri corrected a misspelled word in a message that Claude had already answered in his Cowork project's chat, then waited for a reply that never came. His employer deploys Claude Desktop with its own model provider and has turned on the project coordinator.

This is expected. When an edit to an answered message changes nothing, as with a typo fix, Claude might not reply again.

A second case also looks like silence. Suppose the message started a thread, the thread's work was stopped before it was done, and the thread is now resolved. Then Dmitri's edit waits, and it goes to the thread with the next message there.